**Key size and lifetimes for the certs in a manual MCP tunnel setup? I guessed one year for both.**

Anthropic's example `openssl` commands for manually provisioning an MCP tunnel (Claude Platform, research preview) use two different lifetimes, and neither is a year. The self-signed CA, with subject `/CN=mcp-tunnel-ca`, is issued with `-days 3650`. The server certificate that this CA signs has subject `/CN=${TUNNEL_DOMAIN}`, where `TUNNEL_DOMAIN` is your tunnel's domain, and is issued with `-days 90`. The key type is shared: both are generated with `-newkey rsa:2048`, meaning RSA 2048. Since manual mode has no renewal CronJob, keep `data/ca.key` so you can sign the next 90-day server certificate yourself.